A plant that wants help quoting make-to-order jobs, writing up nonconformances and 8Ds, diagnosing breakdowns or reporting its morning numbers can find twelve skills for such tasks in one plugin. Anyone adopting them should know the stated terms first: the code comes AS IS with no warranty, nobody actively maintains or monitors it, and contributions are not accepted, because it is a reference implementation. The plugin is Claude for Manufacturing, published in the GitHub repository anthropics/claude-plugins-official.